Embedded websites and entry points are two features of an MCP App whose availability depends on the listing's label when the connector is in the Claude directory. Both are available only under a Verified listing. A directory connector labeled Community, which is the default after Anthropic's automatic policy scan, does not get them. The connector's tools are unaffected and run the same way under either label.